The Supabase plugin for Claude Code names several key features in its marketplace listing. It executes SQL queries and supports table design with migration tracking. It also creates and manages projects, retrieves logs for debugging, generates TypeScript types from the database schema, and deploys Edge Functions.